**Switching permission modes during a classifier check**

A mode switch during a check is one of the fallback cases of Claude Code auto mode, in which a classifier model reviews actions instead of you. If you change permission modes while a classifier check is still pending, Claude Code discards a verdict that the new mode wouldn't have requested. You're then prompted for approval. The exception is `dontAsk` mode, which denies anything that would prompt, so there the action is auto-denied.